**Q: My analysts start every investigation from bare indicators with no background. How does Anthropic say Claude helps with that?**

Anthropic's cybersecurity page calls this use case "Build threat context," and its aim is to give scanning and response a map to work from. Anthropic describes two stages. First, Claude derives a threat model from the team's codebase and its past vulnerabilities. It then enriches raw indicators with infrastructure links, attribution and ATT&CK mapping, which ties activity to a catalog of attacker tactics and techniques. The intended result is that analysts start with context. Two open-source tools go with this use case: the Threat Intel Enrichment agent and the Threat Model skill.